**Remote Control and `ANTHROPIC_BASE_URL`**

Remote Control in Claude Code was disabled, as of version 2.1.196 (June 29, 2026), whenever `ANTHROPIC_BASE_URL` pointed at a non-Anthropic host. This brought that configuration in line with existing behavior, since Remote Control was already disabled under `CLAUDE_CODE_USE_BEDROCK`, `CLAUDE_CODE_USE_VERTEX` and `CLAUDE_CODE_USE_FOUNDRY`.